To keep requests small, the author of a bicycle-shop repair chatbot wrote code that drops old messages before each call to `claude-sonnet-5-5`. The bot then loses details that customers gave at the start.

Message threads, a beta feature of the Claude Messages API, give smaller requests without dropping history. The API holds the conversation briefly and rebuilds it before calling the model, so the client sends only the new turn.

Two additions are needed. The first is the required beta header, whose value is exactly `message-threads-2026-08-12`. The second is the `thread` parameter. The first request sends the full conversation, `system` and `tools`, plus:

```json
"thread": {"type": "create"}
```

Later requests carry the same beta header, omit `system` and `tools`, and send only new messages, plus:

```json
"thread": {"type": "continue", "previous_message_id": "<previous id>"}
```

Each new response `id` goes into the next turn.